Live event streams and after-the-fact transcripts of Cowork or Claude Code can be combined, because both carry common organization and user identifiers. The stream, delivered per event to infrastructure you operate, is OpenTelemetry (OTEL) logging, which is also able to capture prompts and responses. The retained per-session transcripts, held by Anthropic and recommended by Anthropic for session content, come from the Compliance API.